**Q: I own an organization in Claude for government, so I should be able to change our seat count myself, correct?**

That depends on who manages the billing account, the funding pool that pays for one or more organizations in your tenant. The Seats section of the Billing page shows the seats allocated to your organization, and whoever manages the billing account is the party that can change them. If your tenant administrators manage the account, you need to ask a tenant administrator to make the change. If your own organization manages the account, a Primary Owner sees the account's seat pool in that section and can set the numbers for each tier directly.